Nadia, a network engineer, heard that an administrator issued a new key for the proxy her company runs alongside its Claude Code machines. She wonders whether that key could also add machines to the pool, and whether she can read it back from the logs.

The Compliance API activity feed (`GET /v1/compliance/activities`) records this event as `claude_code_runner_pool_proxy_key_minted`: an administrator minted an agent proxy key for a self-hosted runner pool. An agent proxy key is a key that a customer-run agent proxy trades for short-lived proxy tokens.

The answer to both of Nadia's questions is no. An agent proxy key cannot register runners. Runners join a pool with a registration key, whose minting is logged separately as `claude_code_runner_pool_secret_minted`. The agent proxy key itself is never recorded, so the activity confirms that the key was minted without revealing its value.